An `approval_required` error from the Claude Admin API says your organization doesn't have Anthropic's approval to turn off Anthropic Human Review. It can answer a request that attaches a customer-owned Amazon S3 bucket for Enterprise Frontier Safeguards (EFS, beta), or a Create Workspace request with the bucket attached, in which case no workspace is created. Keep it apart from `workspace_policy_violation`, an attach error raised when your organization's own policy refuses the request, for example a policy that requires Anthropic Human Review.